**Q: Only about 1% of my Claude prompt varies between calls, so 99% of it should come from the cache, right?**

What counts is where the change sits, not how large it is. Claude's prompt cache is a byte-exact prefix match that walks the request in a fixed order: tools, then the system prompt, then messages. At the first byte that differs, everything positioned after it is invalidated and is written to the cache again instead of read.

So if your varying 1% is a timestamp or a queue position placed ahead of the stable prefix, each request becomes a full cache write. Put that text at the end of the newest user turn, after the last cache breakpoint, and the stable content ahead of it still matches.